Last quarter, an entry at Oluwaseun's nonprofit landed in the wrong month, charged to the wrong department, with a description that read only "adj." He is the finance director and wants such slips caught before anything is finalized.

The journal-entry skill in Anthropic's finance plugin includes a review checklist, the fourth step of its workflow, to be verified before finalizing. Several items address accuracy directly: debits equal credits, the accounting period is correct, and account codes are valid and map to the right general ledger (GL) accounts. It also verifies that amounts are calculated correctly with supporting detail, that department or cost center coding is correct, and that the memo is "clear and specific enough for audit." Each of Oluwaseun's three slips matches an item: period, coding and memo. The checklist does not replace people, because qualified financial professionals should still review all entries before posting.